Hana coordinates events at a museum, and on a busy afternoon she has a task she would gladly hand off, but she also has a caterer waiting on the phone. Her department works in a shared Slack channel. She wonders whether she needs special standing to ask the team's AI assistant for help, or whether only the person who set it up can.

With Claude Tag, which Anthropic released in beta on June 23, 2026, for Team and Enterprise customers, anyone in a channel that Claude has been given access to can delegate work. Hana types @Claude in the channel, which is called tagging, and describes the task. She can then take the caterer's call and get on with other work. The condition is that her team has given Claude access to that channel.